**Q: I read that Microsoft Foundry supports ten Claude models for changing effort inside a conversation. Can I count on Fable there?**

Only when Foundry is hosted on Anthropic. The count of ten belongs to that hosting, which matches the Claude API's list for per-message effort and includes Claude Fable 5.2 and Claude Fable 5.1.

Microsoft Foundry (hosted on Azure) supports five models: Claude Opus 5.5, Claude Opus 5, Claude Sonnet 5.6, Claude Sonnet 5.5 and Claude Haiku 5.5. The five that it leaves out are Claude Opus 5.6, Claude Fable 5.2, Claude Fable 5.1, Claude Mythos 5.2 and Claude Mythos 5.1.

Under either hosting, per-message effort is a Messages API beta. You add a `role: "system"` message carrying `output_config.effort` and send the `mid-conversation-output-config-2026-07-01` beta header. Find out which hosting your deployment uses before you pick the model.